**Briefing: the security model of the Autonomous Coding Agent Demo**

The Autonomous Coding Agent Demo, part of Anthropic's claude-quickstarts repository, uses a defense-in-depth security approach, meaning that several layers of protection are combined. Two of the demo's source files implement it: `security.py`, which holds the bash command allowlist and validation, and `client.py`, which holds the Claude SDK client configuration.

There are three layers:

1. **OS-level sandbox.** Bash commands run in an isolated environment.
2. **Filesystem restrictions.** File operations are restricted to the project directory only.
3. **Bash allowlist.** Only specific commands are permitted, and the security hook blocks any command that is not on the list.

The allowlist has four groups:

| Purpose | Permitted commands |
|---|---|
| File inspection | `ls`, `cat`, `head`, `tail`, `wc`, `grep` |
| Node.js | `npm`, `node` |
| Version control | `git` |
| Process management | `ps`, `lsof`, `sleep`, `pkill` (dev processes only) |

The other files in the `autonomous-coding` folder have different jobs. The main entry point is `autonomous_agent_demo.py`, and `agent.py` contains the agent session logic. Progress tracking utilities are in `progress.py`, prompt loading utilities are in `prompts.py`, and `requirements.txt` lists the Python dependencies. The `prompts/` folder holds the application specification `app_spec.txt`, the first session prompt `initializer_prompt.md` and the continuation session prompt `coding_prompt.md`.